**Q: We process brain, blood and tumor samples in the same lab. Should the mitochondrial cutoff differ between them?**

It may need to. The scverse QC guidelines in the single-cell-rna-qc skill of Anthropic's bio-research plugin give tissue-specific adjustments for MT%, the percentage of a cell's counts that come from mitochondrial genes. Brain and neuron samples may need a higher MT% threshold of 10-15%. Blood can be filtered more stringently, at 5-8%. For tumor samples the guidelines give no number, but they say these samples often need more permissive thresholds because of biological variation. For comparison, the guidelines' default hard threshold is 8% mitochondrial content, applied in addition to MAD-based (median absolute deviation) outlier detection.